**Cluster recovery on GKE 1.37.2-gke.1325000 or later**

Cluster recovery is the path for a self-hosted Claude Managed Agents install that still shows the Agent Sandbox `v1alpha1` API once Google Kubernetes Engine (GKE) has reached 1.37.2-gke.1325000 or a later version. Those versions remove `v1alpha1`, and without the move to `v1beta1` no sandbox starts. The order differs from earlier GKE versions: don't start with the move. If the stored CRD versions or a Helm manifest show `v1alpha1`, recover the cluster.